`IMeetingAICompanionQueryHelperEvent` is the interface that a Windows app subclasses to receive AI Query events from the Zoom Meeting SDK. AI Query is the AI Companion feature for asking questions about meeting content and getting AI-generated answers. In the AI Companion example of the partner-built Zoom plugin in anthropics/knowledge-work-plugins, the subclass is named `AIQueryEventHandler`, and an instance of it is registered on the `IMeetingAICompanionQueryHelper` through `SetEvent`.

```cpp
class AIQueryEventHandler : public IMeetingAICompanionQueryHelperEvent {
public:
    void onQueryStateNotSupported() override {
        // Meeting doesn't support AI query
    }
    // ... remaining callback overrides
};

AIQueryEventHandler queryHandler;
queryHelper->SetEvent(&queryHandler);
```